**Q: My Claude Agent SDK run finished cleanly with no exceptions, so I figure the telemetry made it to our collector. Safe assumption?**

No, a clean run proves nothing about delivery. By default, your application sees no error when the OpenTelemetry Protocol (OTLP) endpoint is unreachable or rejects the data. The agent keeps working, and the Claude Code CLI, which performs the export on the SDK's behalf, discards the telemetry.

Verify from the receiving side: once the task completes, look in your collector's logs for incoming spans, metrics, and log events. If nothing shows up, setting `CLAUDE_CODE_OTEL_DIAG_STDERR=1` alongside the exporter variables lets you see the exporter errors.